**Resilient cyber infrastructure and who Anthropic said it would build it with**

Resilient cyber infrastructure is something today's highly capable AI models demand, according to Anthropic. To build it, the company named four kinds of collaborators it would keep working with: government partners, organizations, open-source maintainers and the broader industry. The commitment appeared in Anthropic's cyber defense announcement of August 21, 2026, which was about bringing the cybersecurity capabilities of Claude Mythos 5 to more defenders.